**Not copied to your storage** is a choice that may appear under **Safety Case and Transcript storage** on a workspace's Data retention page on Claude Platform. Selecting it lets you save only **Sealed Safety Data storage** for Enterprise Frontier Safeguards (in beta) with your Amazon S3 bucket. If the page doesn't offer the choice, contact your Anthropic account team.